# Questions and answers: what the `cma-sandboxes` chart does and what you do first

These answers concern installing Claude Managed Agents self-hosted sandboxes on Kubernetes with the `cma-sandboxes` Helm chart.

**What comes before anything on the cluster?**
You need a self-hosted environment, created with `ant beta:environments create --config 'type: self_hosted'`, and an environment key for it. The Console issues the key.

**Will the chart make its namespace?**
No. Create it yourself with `kubectl create namespace cma`, then apply two labels so that every pod in it is held to the restricted Pod Security Standard:

```sh
kubectl label namespace cma pod-security.kubernetes.io/enforce=restricted pod-security.kubernetes.io/enforce-version=latest
```

**What is the install command?**
Once the namespace, the environment Secret, the dispatcher's certificate and a settings file such as `cma-values.yaml` exist, run:

```sh
helm install cma oci://us-docker.pkg.dev/anthropic-public-registry/sandboxes/charts/cma-sandboxes --version <version> --namespace cma -f cma-values.yaml --wait
```

Because of `--wait`, the command returns only when the dispatcher is ready.

**Do I pick image versions separately?**
Not by default. The chart's version is the release's version, and the chart tags both the dispatcher image and the sandbox image with it. It pulls them from `us-docker.pkg.dev/anthropic-public-registry/sandboxes`.

**How many ready sandboxes should I see afterwards?**
Look at the warm pool, the set of pods kept ready ahead of sessions, with `kubectl -n cma get sandboxwarmpool cma-sandbox`. The READY column should climb to 2 on `eks` and `generic` clusters. On GKE it remains at 0, which is the expected state there.